**Turning Claude Code on or off in Claude Desktop from IT tooling**

An IT team that needs to switch the Claude Code feature of Claude Desktop on or off across its computers does so with a device policy. Auto-updates can be governed the same way on Windows and macOS. Linux machines take their policy from a file. Windows machines use group policy, with the values stored in the registry under `SOFTWARE\Policies\Claude`. Macs are managed through MDM tools such as Jamf or Kandji, which configure the preference domain `com.anthropic.claudefordesktop`.